**A model to consult is not a subagent**

Planning help or a review from another model, obtained while the session's agent keeps doing the work itself, is configured apart from delegation in Claude Managed Agents (beta). The `predefined_agents` lists hold agents and are the wrong place for it. The session's primary thread, its session-level event stream, gets a model it can consult mid-turn from the `advisor` setting of the `multiagent` block:

```json
"advisor": { "type": "enabled", "model": "<model id>" }
```

Consultations are billed at the advisor model's rates, and Amazon Bedrock has no advisor models.